"Continue automatically at usage limit" is an option in Claude Code's `/config` settings. It controls a behavior that arrived in Claude Code 2.1.234 (August 17, 2026): once a claude.ai usage limit reset, Claude Code continued the session on its own. Anyone who prefers to resume the work by hand can open `/config` and switch this option off.